**Reviewing a teammate's config with `allow_package_managers` turned on. What does that grant, is the set fixed, and should it worry me?**

For a Claude Managed Agents (beta) cloud environment on `limited` networking, `allow_package_managers` set to `true` gives the sandbox outbound access to a group of public package registries and code hosts, in addition to whatever `allowed_hosts` contains. The default is `false`, so your teammate opted in. The set isn't fixed: Anthropic maintains the host list and can change it. Whether to worry depends on the agent's input. If it processes untrusted content, a successful prompt injection could use one of those allowed hosts to copy files out of the sandbox. Java and PHP spell the field `allowPackageManagers`; C# and Go use `AllowPackageManagers`.